**Onboarding checklist for a company whose customer will hold an EFS bucket**

Use this list if your company offers Claude to its own customers and one of them will create an Amazon S3 bucket for Enterprise Frontier Safeguards (EFS) with the Terraform setup file. Your company registers the bucket and runs the test. The customer runs Terraform.

1. **Collect three values first.** Before any apply, the customer sends you its AWS account ID, the bucket name and the AWS region.
2. **Check the name.** It needs 3 to 63 lower-case letters, digits and hyphens, and must start and end with a letter or digit. The customer then applies with that same name. If any AWS account already owns it, the apply halts with nothing created.
3. **Check the region.** AWS GovCloud (US), China and other separate parts of AWS do not work, because the Anthropic account that the roles trust exists only in the standard regions. Anthropic recommends us-east-1, but the region in the Claude Console's command takes priority. A bucket anywhere else fails "Test setup".
4. **Send two IDs.** One is the Anthropic organization ID, which must be copied exactly and is unrelated to AWS Organizations. The other is the customer's user profile ID, which starts with `uprof_`.
5. **Have the customer apply.**

```bash
terraform init
AWS_REGION=us-east-1 terraform apply -var "bucket_name=<bucket name>" \
  -var "organization_id=<organization id>" -var "region=us-east-1" \
  -var "user_profile_id=uprof_011CZkZCu8hGbp5mYRQgUmz9"
```

The `user_profile_id` flag belongs on every apply unless the customer's copy already contains the value. It limits the roles to Anthropic's calls for this customer. Left empty, the roles would accept calls for your whole organization, which can include your other customers. The apply also stops if `AWS_REGION` or the AWS profile disagrees with the `region` variable.

6. **Wait for confirmation, then test.** The customer reports that the apply is done, and your company presses "Test setup".